"Does the machine start empty?" asked the developer of a bird-sighting statistics app. His agent would load volunteers' counts into a database, run scripts over them and filter files on the command line, and he had budgeted a day for installing the basics.

Much of that day may be unnecessary. In Claude Managed Agents (beta), each session (one agent run) on a `cloud` environment gets a fresh Linux container called a sandbox. Cloud sandboxes come with common language runtimes, databases and command-line tools already installed. The Cloud sandbox reference has the full list, so he should check his specific tools against it first.

Anything missing goes in the environment's `packages` field, which installs packages before the agent uses the sandbox. With `limited` networking, `packages` also requires `allow_package_managers` set to `true`; otherwise the API rejects the request with a 400 error.